To have pull request reviews apply included rule files and most subdirectory instructions along with the root instructions, a team needs its review file on a protected branch. When neither the default branch nor the base branch has any protection, only the root file is read. Claude Code's Code Review therefore works best with two steps done: merge `REVIEW.md` into the default branch at the repository root, then turn on protection for that default branch.